Claude reads, writes, and edits sandbox files on the Claude API through three commands of the code execution tool. Reading uses `view` and a `path`. Writing uses `create`, which adds `file_text`. Editing uses `str_replace`, which takes `path`, `old_str`, and `new_str`, as in this `input`:

```json
{
  "command": "str_replace",
  "path": "config.json",
  "old_str": "\"debug\": true",
  "new_str": "\"debug\": false"
}
```

The outcome arrives next in a `text_editor_code_execution_tool_result` block, linked by `tool_use_id`. All three commands appear in `server_tool_use` blocks named `text_editor_code_execution`.